Five business days before the comment deadline is the date set aside so that internal review can happen ahead of a regulatory filing. In Anthropic's claude-for-legal repository, the regulatory-legal plugin asks about a filing deadline reminder for that date when the decision recorded for a comment period is "filing". The prompt comes from the `comments` skill, after a decision is entered with a command such as `/regulatory-legal:comments --decide CMT-001`.